Brief-section-drafter, a skill in the litigation-legal plugin of Anthropic's claude-for-legal repository, tells Claude to label every citation in a draft with where it came from. The tags are:

- `[Westlaw]`, `[CourtListener]`, `[Trellis]`, `[Descrybe]`, or the MCP tool name, for citations retrieved from a legal research connector
- `[web search — verify]` for citations found by web search
- `[model knowledge — verify]` for citations recalled from training data
- `[user provided]` for citations that the partner or senior associate supplied

The skill calls this practice "Source attribution."